An engineer changes the primary color in her team's GitHub repository, which is where their Claude design system was imported from. She hesitates to refresh it because designers have written many notes on its page. A colleague, meanwhile, asks whether last month's deck will pick up the new color.

For a design system that came from code, the way to keep it current is to change the code, then sync from GitHub again. Notes and page edits are kept.

The existing deck won't change by itself. Each deck or design keeps its own copy of the design system from when it was made, so the colleague has to ask Claude to update it. A design system is a company's design decisions in reusable form, and in Claude it's in beta on Pro, Max, Ultra, Team and Enterprise plans.